# Pairing session: why the support bot's diagnostics look odd

*Two developers read logs from a support bot on the Claude API. It uses cache diagnostics, which compares consecutive requests to explain prompt cache misses.*

**Ines:** Turn two always says `previous_message_not_found`. Did we change the prompt?

**Tomas:** That type is no evidence of a change. It means the API holds no stored fingerprint for the `id` we sent. What does turn one put in `diagnostics`?

**Ines:** Nothing. We had no earlier `id`, so I skipped the object.

**Tomas:** That's the cause. The first request should send `"diagnostics": {"previous_message_id": null}` to opt in. Every turn after that passes the `id` of the response just before it.

**Ines:** We also see it when a customer comes back much later.

**Tomas:** Too much time between turns does that, and so does an `id` from a different workspace. Comparisons need the object on each turn and requests close together.

**Ines:** Here's one with `{"cache_miss_reason": null}`. Is that a pass?

**Tomas:** It's inconclusive. The comparison was still running when the response was serialized, which can happen if the response starts very quickly. Check the following turn.

**Ines:** The next one reads `messages_changed`.

**Tomas:** So model, system and tools match, but an earlier entry in `messages` was altered, reordered or removed instead of appended to. Do we edit or truncate history?

**Ines:** No, but we rebuild `tool_result` blocks from our database before resending.

**Tomas:** If they serialize differently the second time, that explains it. Make the history append-only, and echo assistant `content` and tool results back exactly as they were.